**`&lt;` and `&gt;` in tool results**

`&lt;` and `&gt;` are the replacements for `<` and `>` that an application should apply to third-party text before placing it in a tool result, when it uses async tools (slow calls whose results are sent later) on the Claude Messages API. In Python:

```python
escaped = text.replace("<", "&lt;").replace(">", "&gt;")
```

The exception is text that Claude has to see exactly as written, such as source code that it edits. Escaping reduces prompt injection risk and does not eliminate it.